Finished decks and product screenshots show a brand in use, so they give Claude more material for drafting a design system than a guidelines PDF does by itself. They can be added along with logos, fonts or a token file whenever a company keeps its brand in files. The card for this on a new design system's page is Upload brand files. It is part of a beta on Pro, Max, Ultra, Team and Enterprise plans that isn't available on the Free plan.